A mention of vacation, PTO, days off, sick days or leave signals time-off work in Remote. That work includes checking leave balances, managing public holidays, and four actions on a time-off request: submitting, approving, declining and cancelling it. In the Remote.com plugin from the Claude marketplace, the skill responsible is `remote-time-off-workflow`.